**Unattributed turns and permission answers in remote sessions**

Several people may take part in an agent-owned remote session, and some turns cannot be tied to a single human account, for instance when no sender was recorded. The Claude Compliance API returns null for the sending account on those turns. Permission entries follow a narrower rule: a request or answer carries an account identifier only if the control event's `decided_by` value is `user`, and not when it is `service`, `none` or null. Both behaviors belong to the `sent_by_user_id` field of a transcript entry.